A .NET application that connects to a Model Context Protocol (MCP) server on its own adds two packages, the official MCP client and Anthropic's conversion helpers:

```bash
dotnet add package ModelContextProtocol
dotnet add package Anthropic.Mcp
```

To give the server's tools to `client.Beta.Messages.ToolRunner()`, the C# code passes its MCP client to `BetaMcp.ListToolsAsync(mcpClient)`. Prompt messages reach Claude API format via `BetaMcp.Messages(messages)`. For a resource, the choice is `BetaMcp.ResourceToFile(resource)` when uploading it as a file or `BetaMcp.ResourceToContent(resource)` when placing it in a message as a content block.